**Letting a team pace itself against a time allowance**

Giving a multi-agent team a target duration can be done with no change to the prompts. The line appended to each agent's newest user message simply shows the allowance beside the time used, as in `[elapsed 252s / 600s]`, and agents get no further explanation. Nothing in the code stops a run at 600 seconds, because the value is for display only. This is the latency budget from "Multi-agent teams under latency pressure and budgets", a Python Claude Cookbook recipe built around `claude-fable-5-1`, whose effect may vary on Claude Opus 5 and earlier models.